Two teams at an online furniture retailer are happy with their Claude features' answer quality but have other complaints. The product-description generator costs more each month than finance likes. The live shopping assistant makes customers wait too long. Both teams fear that trimming anything will make outputs worse.

Each already has an eval from `/claude-api build-eval`, meaning a set of inputs, a runner and a grader with a baseline score. The claude-api skill has a follow-on workflow for each goal:

- `/claude-api cost-optimize` is for cutting spend while quality holds, which fits the description generator.
- `/claude-api latency-optimize` is for cutting response time while quality holds, which fits the shopping assistant.

The eval supplies the measure of whether quality held. If either workflow sent a team to build the eval first, they make the eval durable and then return to that workflow.